**We set `CLAUDE_CODE_AUTO_MODE_SERVER` to `0` so Code sessions in Claude Desktop don't send session details to our provider. That keeps working, right?**

Only until Claude Code's built-in safety check ends on February 16, 2027, at 10 AM Pacific Time (18:00 UTC). After that, Claude Desktop sessions ask the provider for the Auto mode review even when the variable is `0`, and each such request describes the session with details like folder paths and a user name.

If you rely on the variable for this with Amazon Bedrock Mantle, turn off **Allow Auto mode** (`autoModeEnabled`) before the check ends. That doesn't cover everything: in Claude Desktop 19.39161.1 or later, Claude tab sessions in Manual mode still request a provider review of shell commands, except in the main conversation on earlier models such as Claude Sonnet 4.5.